Input sessions are the past transcripts, 1 to 100 per job, that a Claude Managed Agents dream mines while it reorganizes a memory store. They are also the driver of what the dream costs. Spending scales roughly linearly with two things: how many sessions are supplied and how long they are. Dreams are in research preview and are billed at standard API token rates for the selected model.